**Our federation rule is already enabled for a workspace outside Terraform. Can I bring that under the Anthropic provider with an import, and does it need both IDs?**

Yes on both counts. The `anthropic_federation_rule_workspace` resource in the Anthropic Terraform provider supports import, and the `terraform import` command takes one composite ID made from two parts: the federation rule ID first, then a slash, then the workspace ID.

```shell
terraform import anthropic_federation_rule_workspace.example_federation_rule_workspace '<federation_rule_id>/<workspace_id>'
```

Replace `<federation_rule_id>` and `<workspace_id>` with your real values, and change `example_federation_rule_workspace` to the name of the resource block in your configuration. The two parts correspond to the resource's required arguments, `federation_rule_id` and `workspace_id`.